**A task that only reads, a key that can delete**

An agent on Claude Managed Agents (beta) is asked to summarize records from an outside service, and the API key in its vault (credential store) also permits deleting them. The task never calls for deletion, yet the agent is able to perform any action the key authorizes, so unexpected behavior could reach that far. Storing a key limited to what the summary needs shrinks the possible damage. This practice is minimal key scoping.